**Q: I'm new to Claude Tag. What actually makes Claude understand how my team works, beyond whatever I type in one message?**

A: Four features in Claude Tag build that understanding, and each one covers something different:

- **Connections** show Claude what tools your team uses and what information is at hand.
- **Corrections**, kept through memory and channel instructions, teach Claude how your team thinks.
- **Untagged replies** teach Claude when to act on its own initiative.
- **Routines** teach Claude when to start work without being asked.

If Claude lacks information, look at connections. If it has the information but doesn't approach the work the way your team would, correct it through memory or channel instructions.